**Our spend per task is higher than I'd like. Which cost levers does "Building with the Claude 5.5 Family" go over?**

Three of them. Anthropic's on-demand webinar "Building with the Claude 5.5 Family" presents effort levels, prompt caching, and orchestration as ways to lower cost per task. Orchestration here means dividing a job between two models: Claude Opus 5.5 plans, and Claude Sonnet 5.5 executes. Anthropic describes Sonnet 5.5 as a faster, lower-cost complement to Opus 5.5 on the Claude Platform. The three techniques are shown by Anthropic's Applied AI team, in the same practical part of the session that covers building evals from your own tasks and choosing the right model.